# Path-scoped rules in Claude Code

A rule in Claude Code is a markdown file of instructions kept in a project's `.claude/rules/` directory. A rule there with no `paths` frontmatter loads at launch. Adding a `paths` field in YAML frontmatter, between `---` markers at the top of the file, makes the rule conditional: it applies only while Claude is working with files that match the listed glob patterns.

```markdown
---
paths:
  - "src/api/**/*.ts"
---

# API Development Rules

- All API endpoints must include input validation
- Use the standard error response format
```

## What triggers the load

The rule above enters Claude's context when Claude uses the Read, Write, or Edit tool on a matching file. Viewing a matching file through a Bash command that counts as a read, such as `cat` or `head` on a single file, triggers it as well.

Shell commands that change a file are the exception. If Claude modifies `src/api/users.ts` with something like `sed -i`, the path-scoped rule doesn't load. Instructions that must also cover such changes belong in a rule that loads when a session starts, meaning one without `paths`.

## What the frontmatter can hold

Claude Code reads exactly one frontmatter field from a rule, and that field is `paths`. It is optional, and its value can be a YAML list, as above, or a comma-separated string. Any other field is ignored, and no error is reported. Before the rule goes into context, Claude Code removes the frontmatter, so text written between the `---` markers never reaches Claude as part of the rule.